A QA engineer wants Claude to click through her company's invoicing software on a test machine she runs herself, and also to drive a local browser through the web version. Her account uses Claude Fable 5.2 on Amazon Bedrock, and she would like ready-made glue code.

Anthropic's SDKs include classes that connect browser use or computer use, Claude's ways of operating a browser or a desktop, to your own browser or desktop. They match her goal, but Anthropic's docs list neither Claude Fable 5.2 nor Claude Mythos 5.2 on Bedrock for these classes. Bedrock serves the two models only on `bedrock-runtime`, so general Bedrock support does not settle it.

She should not count on those SDK classes in this setup. Her plan needs either a platform and model pairing whose support she has checked, or another approach to the automation.